The founder of a small web agency bills by the hour. AI tools have shortened his projects, so each finished job now earns less, and he wants to see how another firm prices work that goes quickly.

Headstart, an AI-native software development company, charges a flat fee, meaning a set price in place of a charge for each hour worked. Anthropic's case study on Headstart says that the speed it gains from Claude allows it to operate on a flat-fee model rather than hourly billing, and that this passes the efficiency gains on to clients. The speed in question is large by the case study's account: Headstart can quote timelines 10x faster than industry standard and consistently deliver, and it finished one project in two weeks against a client CTO's estimate of 4-8 months.